For developers already comfortable working in a terminal, the learning curve was virtually zero, according to Anthropic's customer story on the Japanese cloud integrator Classmethod. The reason given is the tool's design as a command-line interface, or CLI. That tool is Claude Code, which Classmethod said "has a low learning curve as a CLI tool" and which fit seamlessly into its existing development environments.